**Q: Anthropic published the GitHub prompting tutorial itself, so everything in it is the official word for any Claude model, right?**

Not quite. The tutorial at https://github.com/anthropics/prompt-eng-interactive-tutorial is Anthropic's example-filled course on prompt engineering fundamentals, but it was written for Claude 3 models. Anthropic's instruction is to follow the "Prompting best practices" page wherever that page and the tutorial differ.

"Prompting best practices" is the living reference for prompting Claude, and it holds the model-specific tuning guidance for Claude's latest models. You can still work through the tutorial to learn the basics. When a lesson recommends something the best practices page handles differently, go with the page:

https://platform.claude.com/docs/en/build-with-claude/prompt-engineering/claude-prompting-best-practices